**Getting back text cleared from agent view's input**

Clearing a half-written task description in Claude Code's agent view doesn't have to mean retyping it. Agent view is the research-preview screen that lists your background sessions above an input for describing new work. If you wipe that input and want the text back, there is a keyboard shortcut that restores it. Claude Code added this in v2.1.323, and the key combination is `Ctrl+Y`.